# Adding versus modifying a plugin in claude-tag-plugins

CONTRIBUTING.md in the GitHub repository anthropics/claude-tag-plugins, which holds @claude's plugins for SaaS services, treats new plugins and changes to existing ones differently.

Both jobs share one exact layout under `<service>/`. The manifest is `.claude-plugin/plugin.json` (name, description, version). Inside `skills/<service>-api/` sit `SKILL.md` (connection guide and core operations), `references/` (full endpoint catalogs, read on demand) and, where present, `scripts/` (executable helpers).

| Part | New plugin | Existing plugin |
|---|---|---|
| Directory | Start from a copy of an existing plugin | Already in place |
| `plugin.json` | Set the new service's name, description and version | No step listed |
| `SKILL.md` | Write the connection guide, core operations, pagination and error handling | On an endpoint change, update it if the operation is documented there |
| `references/` | Add docs as needed | On an endpoint change, update the relevant `references/*.md` file |
| `scripts/` | Add executable scripts if they make the skill richer | Test changes against the real service before opening a pull request |
| Root `README.md` | Add a row to the plugins table | No step listed |

The new-plugin column, read from top to bottom, is the six-step procedure in its given order.

A real-service test means exporting the relevant environment variables and running the script directly. The documented example, with placeholder values, is:

```sh
export GLEAN_BASE_URL="https://your-company-be.glean.com"
export GLEAN_API_TOKEN="your-token"
enterprise-search/skills/enterprise-search/scripts/es_search.sh "test query"
```